**Could someone give me a tour of the session viewer layout before I demo it to my team?**

The Claude Console session viewer for Claude Managed Agents (beta) has three areas.

The timeline minimap is a zoomable overview of activity over time. A multiagent session gets one lane per thread. Selecting a lane shows that thread, and selecting a mark jumps to the event it represents.

The transcript is the conversation itself, grouped by model request.

The Inspector is a side panel that you can resize. It holds details about the session in five tabs: Session, Events, Tools, Resources, and Threads.

If teammates want to follow along on their own screens, they need to be Developers or Admins, as the viewer is limited to those roles.